**Asking Claude to put a file in an app's folder**

A request like "Put this in my Receipts folder" tells Claude the destination for a file in an app. Before making it, add the app from the connectors directory and identify the file by dragging it in, attaching it, or telling Claude which one you mean, which can be something Claude itself created. Should an approval request appear, confirm that both the file and the app are the right ones before allowing the send. This flow is the sending side of file transfers with connectors, a beta feature.